**`allowed-tools` in the action-creator skill**

The `action-creator` skill in Anthropic's Email Agent Demo opens with frontmatter, the metadata block at the top of its SKILL.md file. One field in that block, `allowed-tools`, lists four tools: Write, Edit, Read and Glob. The skill's job is to create TypeScript action template files that run email operations when a user clicks them in chat. The relevant lines read:

```
name: action-creator
allowed-tools: Write, Edit, Read, Glob
```